**My rule of thumb has always been 750,000 words per million tokens. Still valid for Claude Fable 5.2's context window?**

That estimate is out of date for newer models. About 750k words per 1M tokens describes models that came before the current tokenizer (the component that splits text into tokens), which arrived with Claude Opus 4.7. With the current tokenizer, 1M tokens holds roughly 555k words, or about 2.5M Unicode characters.

Use the 555k figure when sizing input for the 1M-token context window of Claude Fable 5.2. A 700k-word collection, which the old rule says would fit, is well above the current estimate. All of these numbers are approximate.